**Keeping the conversation out of your approval data (Python)**

A check against stored approvals only protects a risky step if the conversation cannot create those approvals. Text relayed by a tool, or anything in Claude's own output, is the wrong origin for them; the approver or the checking system is the right one. For a Claude Platform agent with async tools (results may come long after calls), the Python set `approved_refunds` follows this rule: the approval system populates it, and the `issue_refund` function only reads it.

```python
approved_refunds: set[str] = set()

def issue_refund(refund_id: str) -> dict[str, str]:
    if refund_id not in approved_refunds:
        return {
            "status": "failed",
            "content": f"Refund {refund_id} has no approval on record. Nothing was paid.",
        }
    # Payment code goes here.
    return {"status": "completed", "content": f"Refund {refund_id} is paid."}
```